# Worked Example: From Codebase Signals to a Recommendations Report

This hypothetical case shows how the claude-automation-recommender skill, from the claude-code-setup plugin in anthropics/claude-plugins-official, turns codebase signals into Claude Code recommendations. Suppose a TypeScript API project has 800 files, Prettier and ESLint configured, a tests directory and payments code.

**Candidate hooks.** Hooks are automatic actions on tool events, and the skill's table gives four PostToolUse candidates here. Prettier suggests auto-format on edit, ESLint suggests auto-lint on edit (Ruff would trigger the same hook), TypeScript suggests type-check on edit, and the tests directory suggests running related tests.

**Candidate subagents.** Subagents are specialized reviewers or analyzers that run in parallel. With 800 files, the project passes the skill's threshold for a large codebase, more than 500 files, so code-reviewer (parallel code review) applies. The payments code matches the auth/payments signal for security-reviewer, which performs security audits. Being an API project, it also matches api-documenter for OpenAPI generation.

**Narrowing the list.** Phase 3 of the skill's workflow tells Claude to include only 1-2 recommendations per category, the most valuable ones for the specific codebase. At most two hooks and two subagents therefore reach the report, and categories that are not relevant are skipped.

**The report.** The template begins with a profile:

```markdown
### Codebase Profile
- **Type**: [detected language/runtime]
- **Framework**: [detected framework]
- **Key Libraries**: [relevant libraries detected]
```

Each recommendation then carries a "Why" line with a specific reason. The closing lines invite the user to ask for additional recommendations in any category and offer help with implementing them.